A program manager notices that unresolved issues in her team's feature documents sit for weeks because nobody knows whose job it is to settle them. Dates are scattered through the text as well, so a dependency on another team was missed.

Two sections in the product requirements document (PRD) format of the write-spec skill, part of Anthropic's product-management plugin, deal with this. Open Questions lists the unresolved questions, each tagged with who needs to answer it: engineering, design, legal or data. Timeline Considerations covers hard deadlines, dependencies and phasing.

With a PRD generated by `/write-spec`, she can read the tags in Open Questions to route each item to its owner, and check Timeline Considerations for the deadlines and dependencies that affect her plan.